Each row of the per-round table in a `/claude-api hillclimb` final report covers one round of changing a Claude-powered app and re-running its eval. The columns are the round, a one-line description of the change, the train score (cases read while iterating), the test score (held-out cases), and the guardrail columns with their ratios to baseline. Flags are reserved for deltas that clear noise. Smaller movements are suppressed or greyed out, which draws the reader's eye to what actually moved.